# Design note: a code reviewer that reuses what it found before

**Need.** A review agent should recognize a bug pattern in new code after meeting it once, even when the new code uses a different concurrency style. Claude's memory tool (`memory_20250818`) fits this need because Claude can write what it learns to files under `/memories`. The evidence here is the Claude Cookbook's Python tutorial "Memory & context management with Claude Sonnet 4.6", published May 22, 2025.

**First encounter.** On the first run there was nothing in memory when Claude Sonnet 4.6 checked. It reviewed a multi-threaded web scraper, named the root cause as a race condition (threads appending to `self.results` and `self.failed_urls` without synchronization), and saved the concurrency pattern for later use. Its stated insight was to avoid shared mutable state in concurrent code.

**Keeping notes current.** Updates go through the `str_replace` command. The call `str_replace /memories/review.md` answered with "File /memories/review.md has been edited successfully". Claude Sonnet 4.6 returned to that same file in the next session and edited it again.

**Transfer to similar code.** A new conversation presented `memory_demo/sample_code/api_client_v1.py`, an asyncio API client containing this logic:

```python
if "error" in result:
    self.error_count += 1
else:
    self.responses.append(result)
```

Although the saved pattern came from thread-based code, Claude Sonnet 4.6 flagged `self.responses` and `self.error_count` as shared mutable state accessed from multiple coroutines. It also qualified the finding, calling the race risk "somewhat overstated" because coroutines switch only at `await` points, while warning that future refactoring could introduce such points. Its recommendation was to return data directly instead of accumulating it in instance variables.